**Q: I've been poking around Anthropic's skills repo on GitHub. The PDF skill has a REFERENCE.md in it. What's that file for?**

The file `skills/pdf/REFERENCE.md` in the anthropics/skills repository is titled "PDF Processing Advanced Reference". It holds advanced PDF processing features, detailed examples and additional libraries that the PDF skill's main instructions don't cover. A skill, in this repository, is a folder of instructions, scripts and resources that Claude loads dynamically to do better on a specialized task.

Among the libraries the file documents are pypdfium2 for Python and two JavaScript libraries: pdf-lib, for creating and modifying PDFs, and pdfjs-dist, for rendering them in the browser. Each one comes with working code examples.